**Retrying after choosing the project from a menu**

Priya, a graduate student, wanted to clear Claude Code's saved history for an abandoned thesis-analysis folder. She couldn't remember where it lived, so she typed the command bare and selected the project from the menu. The run ended with `Couldn't delete`, and she wonders how to repeat it.

The command is `claude purge`, which removes Claude Code's stored state for one project and shows an interactive list when the path is omitted. To finish a failed purge, Priya first fixes the cause or follows the instructions shown for each listed item. Because she picked from the list, her rerun should include the project's path:

```bash
claude purge ~/work/my-repo
```

She replaces `~/work/my-repo` with her own folder. If the failed run used a version before v2.1.339, listed paths inside `~/.claude/projects/`, `~/.claude/tasks/`, `~/.claude/debug/`, or `~/.claude/file-history/` also need manual deletion.